**Where to find full agent examples and validate-agent.sh**

Four full agents for Claude Code plugins are collected in an example called complete-agent-examples, and the AI-assisted workflow is shown in a second example, agent-creation-prompt. Three reference documents sit beside them: triggering-examples, system-prompt-design and agent-creation-system-prompt, the last of which comes from Claude Code. One utility script, `validate-agent.sh`, completes the set. All of these resources ship with agent-development, a skill in Anthropic's plugin-dev toolkit.